`build-quickbooks-app` is one of the components included in the Intuit Developer plugin in the Claude marketplace. It is for building or integrating QuickBooks through the Intuit Developer Platform. The plugin's listing gives uses that include reading, creating, updating and confirming workspaces and apps, working with credentials and `properties_id`, and handling redirect URI registration or a redirect URI mismatch.